Sofia administers the GitHub repos for a game studio that is adding Claude to its pull request (PR) reviews. Her main branch requires one approval, and she assumes this guarantees that a person signs off on each merge.

It doesn't. Separation of duties holds only if branch protection requires a person's approval, and a plain count of required approvals is not enough, because GitHub can count a bot's approving review toward it. With Claude reviewing PRs, Sofia should configure the following:

- Require review from code owners.
- Give every path an owner, and make sure those owners are people.
- Dismiss approvals when new commits are pushed.
- Turn off bypass.
- Keep code owners' credentials away from agents.

With all five in place, the approval on each PR comes from a human who has Claude's findings to inform the decision.